**Three fast tests of a Zoom Contact Center integration**

One full start-to-end run on the target channel shows whether the basic flow of a Zoom Contact Center integration works. Two more tests go with it: calling the engagement context and status APIs to see that their values are valid, and watching that listener callbacks fire on switch and end events with no stale state. Together these are the quick probes of the Zoom plugin's Contact Center Web preflight runbook in Anthropic's knowledge-work-plugins repository on GitHub.